# The `system` parameter in a Message Batch request

`system` is the optional top-level field in the `params` of a Claude Message Batch request that holds the system prompt. A system prompt provides context and instructions to Claude, for example by specifying a particular goal or role. The field accepts either a string or an array of text blocks of the type `TextBlockParam`.

```json
"system": "You are a science tutor who explains ideas in plain English."
```